What happens when streamed tool input cannot be parsed

A tool function registered with the streaming beta tool runner in the Claude API's Python SDK is never invoked with unparseable input. The failure shows up in the caller's own iteration code, as the events of the current turn are being read. A `try` block inside the tool body would therefore miss it. The place to catch it is outside the loop over the runner, and the exception to catch is `ValueError`.

```python
try:
    for stream in client.beta.messages.tool_runner(..., stream=True):
        for event in stream:
            print(event.type)
except ValueError:
    print("tool input could not be parsed")
```